A root cause stated with confidence but wrong ends the investigation, and the fix built on it then fails. To avoid that, Claude is directed to offer several candidate causal chains in ranked order rather than one verdict. Evidence for and evidence against is tied to each link, and every chain carries the least expensive test able to confirm or kill it. That approach is step 5 of the `inspection-to-capa` skill in the Claude for Manufacturing plugin.